The report-only-systems rules in Anthropic's Claude for Financial Advisors plugin include the instruction "Set the report's period yourself." For a portfolio system that runs reports but returns no structured holdings, they tell Claude to set a report's start and end to the period the work covers before running it, and never to pass through a date range that came pre-filled in the parameters. Claude is also to state the period the report covers wherever the report appears, so that a wrong range is visible rather than silent.